Two marketing colleagues ask an agent how many customers belong to the same group and receive different counts, because each query defined the group with its own filter. Their data steward wants to stop this from recurring.

Anthropic addresses the problem in the warehouse skill skeleton in its June 3, 2026 article "How Anthropic enables self-service data analytics with Claude." During discovery, the step where Claude searches the governed semantic layer's measures and dimensions by keyword, the skeleton says to "always check segments." Segments are the named canonical population filters. The skeleton gives its reason directly: hand-rolled WHERE clauses for these filters are the dominant wrong-answer mode. The steward can write the same rule, so that the agent is told to look for the named segment before composing a filter of its own.